Claude Opus 5 took a different position on each of two Claude plans when Anthropic introduced it. On Claude Max, Anthropic made it the new default model. On Claude Pro, Anthropic announced it as the strongest model. The two statements are distinct: the Max claim is about which model is the default, and the Pro claim is about which model on that plan is strongest.